# Aggregation as a strategy in a divided market: the case of WRTN

Anthropic's case study of WRTN, a consumer AI company serving South Korea and Japan, described South Korean AI adoption as sharply split. At one end were hyper-advanced users, who spent hundreds of dollars weekly and chatted with AI characters for hours through open-source clients and their own API keys. At the other end were many people, particularly those over 40, who were unfamiliar with AI technology.

WRTN places itself between these groups. Djay Lee, its CPO and co-founder, said: "There's a big gap between early adopters who are really into this technology and the masses who don't know how to use it properly. We focus on bridging that gap."

The method is aggregation, which means bringing AI services together on a single platform for consumers. Lee tied this to a regional precedent. Over the last couple of decades, he said, local tech startups in Korea, Japan and the broader Asian market have outcompeted big tech companies. They did so, in his account, "by aggregating and localizing services and creating high loyalty customers in a dense population."

Both halves of that formula appear in the results that Anthropic reported for WRTN's use of Claude. The company delivered AI interactions in traditional Korean, and it did so across three kinds of use: entertainment, companionship and productivity. The case study put its audience at 4.5 million monthly active users and said that WRTN was rapidly closing the gap with larger competitors in the Asian market.